A data engineer at a furniture retailer is sizing a job that copies past call-center activity into the company warehouse. Before estimating, she wants to know how many reporting calls exist and whether any of them write data.

The Zoom Contact Center API reference in the partner-built Zoom plugin for Claude, kept in the GitHub repository anthropics/knowledge-work-plugins, groups endpoints by tag. The tag "Reports V2(CX Analytics)" holds 11 operations, and every one uses GET. They divide into three groups:

- Eight historical dataset endpoints under `/contact_center/analytics/dataset/historical/`
- Two historical log endpoints under `/contact_center/analytics/log/historical/`
- One operation logs endpoint, `/contact_center/reports/operation_logs`

She can plan for 11 list calls against the base URL `https://api.zoom.us/v2`. Scope names are defined per operation, so she checks each Zoom API Hub operation page for the exact scopes before implementing.